**How to prepare a document and a question for RAG search in Python**

These steps follow the retrieval-augmented generation (RAG) example in the Claude Academy course "Claude with Google Cloud's Vertex AI". They take a document from raw text to a searchable store and then prepare a question to search with. The code uses the course's functions `chunk_by_section` and `generate_embedding` and its custom `VectorIndex` class.

**Split the document.** Break the source text into manageable chunks. The course's example document is a report named report.md, and section-based chunking divides it into logical sections that can be handled one at a time.

```python
chunks = chunk_by_section(text)
```

**Embed the chunks.** Turn every chunk into an embedding, a numerical form that captures the chunk's semantic meaning. This conversion is what lets the program compare passages mathematically.

```python
embeddings = generate_embedding(chunks)
```

**Fill the vector store.** Create a `VectorIndex` and walk through the embeddings and chunks in pairs. Each call to `add_vector` receives an embedding and a dictionary that holds the chunk's original text under the key `"content"`.

```python
store = VectorIndex()

for embedding, chunk in zip(embeddings, chunks):
    store.add_vector(embedding, {"content": chunk})
```

**Embed the question.** A user's query has to be converted into the same embedding space as the stored documents before it is searched against them. Pass the question to the function that embedded the chunks:

```python
user_embedding = generate_embedding("What did the software engineering dept do last year?")
```

`generate_embedding` therefore appears twice in the flow, first with all the chunks and later with a single question string. At this point `store` holds the document and `user_embedding` is ready for the search step.